Marcus, a backend developer at an insurance-quoting firm, notices an oddity. He sent twenty follow-up messages in Claude Code at a steady pace, then changed which tools were loaded, and the very next reply dragged.

Both observations follow from prompt caching, which reuses the exactly matching start of a request, known as the prefix. Claude Code puts the system prompt first, project context second and the conversation last.

His twenty messages were additions to the conversation layer. They left the system prompt and project context cached. Tool definitions, however, belong to the system prompt. When the set of loaded definitions changes, the system prompt changes, and that invalidates everything, because all later content now sits behind a different prefix.

The slow, more expensive turn happens once, and then the new prefix is cached. Marcus can avoid it by settling his tools before a task begins.